**Which thinking-related features must I strip from a Claude request before sending it with thinking off?**

Two features conflict with thinking off on the Claude Messages API: thinking block clearing, and the `block_binding` field of preserved thinking. Either one returns a 400 error when thinking is turned off.

This is easy to hit when one request builder serves both reasoning and non-reasoning traffic. If the builder sets `thinking.type` to `"disabled"` (as on Claude Haiku 5.5) or `"between_tools"` (Claude Sonnet 5.5), it should drop both features from that request. Also keep the `thinking` object minimal, because with either value it takes no field other than `type`.